**Capping how often a turn is resumed**

Automatic resuming in the Anthropic Python SDK can be bounded in two ways. For a fixed ceiling, such as three continuations per turn, give `BetaAutoResumeMiddleware` the `max_resumes` argument. For a decision made each time a response stops early, supply a function as `should_resume`; with an async client that function may itself be async. The two arguments can be used together.

```python
from anthropic import Anthropic, BetaAutoResumeMiddleware

client = Anthropic(middleware=[BetaAutoResumeMiddleware(max_resumes=3)])
```

Once the limit is hit, the caller gets the turn in whatever state it reached. The limits also govern turns sent through a beta message thread.